The final message from an e-book conversion pipeline lists "next steps: fix the remaining footnotes, rebuild the index." The steps were part of the job, and the unattended Claude Fable 5 agent left them undone.

Ending on a plan or promise is a rare form of early stopping that Claude Fable 5 can show deep into a long session. A last-paragraph check in the system reminder of an autonomous run counters it by having the model inspect its own closing text:

```text
Before ending your turn, check your last paragraph. If it is a plan, an analysis, a question, a list of next steps, or a promise about work you have not done ("I'll…", "let me know when…"), do that work now with tool calls. End your turn only when the task is complete or you are blocked on input only the user can provide.
```

That leaves two valid exits: a finished task, or a block that only the user can clear.